**inventory-planner: inbound stock, rounding and cost**

The inventory-planner skill in Anthropic's Small Business plugin gives Claude three rules for finishing a reorder quantity. First, never size a reorder without subtracting inbound stock; the skill warns that double-ordering a slow item is how a business ends up with three years of it. Second, round to the vendor's pack size and say which direction the rounding went. Third, show the dollar cost of every recommendation, because the owner is deciding about cash and not units.